S&P Global's `earnings-preview-single` skill, part of a partner-built plugin in the anthropics/financial-services repository, defines how Claude derives margins and revenue growth in Phase 6. Both margins are computed per quarter, and y/y (year-over-year) growth compares a quarter with the same quarter one year earlier:

```
Gross margin % = gross_profit / revenue (per quarter)
Operating margin % = operating_income / revenue (per quarter)
Revenue y/y growth % = (current Q revenue - year-ago Q revenue) / year-ago Q revenue
```